On Monday, the engineer at a veterinary appointment service planned two jobs: ask Anthropic to let pet owners create accounts from inside Claude, and tidy up the OAuth app. She wanted to know what could derail the first job.

The feature is sign-up from your connector, part of the Sign in with Claude beta, in which a dialog box in Claude offers **Continue with Claude** to people who add the connector. Two cases stop or cancel a connector review request. One is a change to the OAuth app that starts a review of the app, which cancels an open request. The other is a Claude Console organization with a data setting such as zero data retention, HIPAA readiness, or a customer-managed encryption key, which can't submit connectors in the Console and contacts Anthropic support instead. As a beta, the behavior can change and might not suit production use.